Whether input data crosses the company's perimeter to reach a third-party model API is one thing Claude must learn before writing an AI impact assessment. The other data questions concern what the system ingests, whose personal data is involved if any, and whether the model saw company data in training or is a foundation model without company-specific training. All four come from the intake step of aia-generation, a skill in the ai-governance-legal plugin of Anthropic's claude-for-legal repository.